Where should a nudge go when a bookkeeping agent reconciling hundreds of bank entries goes quiet? Its developer has been pasting "status?" into the history and deleting it on the next request to keep things tidy.

With Claude Fable 5.2, where the platform supports mid-conversation system messages, the fitting tool is a turn-scoped system message, which is a system instruction meant for a single turn. Append it after the latest tool results with `clear_at: "next_user_message"`. The feature is in beta and needs the `mid-conversation-system-clear-at-2026-08-21` header. Suitable wording:

```text
The user hasn't heard from you in a while: say in a few words what you're doing, then continue.
```

The deleting habit has to stop. Every reminder stays in `messages` on later requests, word for word. Removing or rewording one counts as editing an earlier turn, and that invalidates the thinking blocks that come after it.